Can one session draw on credentials from more than one vault? In Claude Managed Agents (beta) it can. A vault holds credentials for the URLs of MCP (Model Context Protocol) servers that the agent declares, and a session is given a list of vault IDs when it is created. That list is the `vault_ids` array. Here TypeScript code attaches two existing vaults:

```typescript
const session = await client.beta.sessions.create({
  agent: agent.id,
  environment_id: environment.id,
  async_tools: { type: "enabled" },
  vault_ids: [firstVault.id, secondVault.id],
});
```